**Where per-tool settings appear in a Managed Agents agent**

A developer who wants to see how one tool of the agent toolset is set up, such as `grep` or `web_search`, reads the agent object that `POST /v1/agents` returns on the Claude API (beta, header value `managed-agents-2026-04-01`). Eight tools have their own configuration object type: `web_search`, `web_fetch`, `grep`, `glob` and `write`, together with `read`, `edit` and `bash`. Those objects sit in `tools`, under the entry whose `type` is `agent_toolset_20260401`, in the array named `configs`.